An IT administrator's organization has IP allowlisting turned on. A colleague is adding a gateway VM for the company's Claude Code runners and asks whether the list of approved addresses needs a change.

It does. With IP allowlisting on, the outbound address of the Claude Code self-hosted Agent Proxy, which is in public beta, must be added to the IP allowlist. The proxy carries the runners' Anthropic API calls and reaches the Anthropic API on port 443.

The address to add is the proxy's outbound one, meaning the address that its traffic leaves from. The administrator should ask the colleague specifically for that value, since setup also uses the address that runners connect to. This step applies only when IP allowlisting is on.